Priya handles finance tooling at a small logistics company. Every month she copies her organization's Anthropic cost figures into a spreadsheet by hand, and she wants her Rust back-office service to fetch them instead.

The Anthropic Rust SDK (anthropic-sdk-rust) has a beta organization analytics resource for cost data, reached through `client.beta().organization().analytics().cost()`. Its single method is `list`, which takes a `CostListParams` value and sends `GET /v1/organizations/analytics/cost`.

```rust
// params: CostListParams
client.beta().organization().analytics().cost().list(params).await
```

Awaiting the call yields `Page<BetaAnalyticsCostItem>`, a page of cost items, so her export code should be written around `BetaAnalyticsCostItem` values. The call chain has to start at `client.beta()`, since this resource belongs to the beta part of the client.